When a partial clone lacks some of its working tree's files and the machine runs an older git version, Claude Code on macOS and Linux refuses the review upload and does not fetch the files. Cloning without `--filter` produces a repository that does upload. On git 2.31 or newer, the partial clone goes up as a working-tree snapshot. Claude Code 2.1.285 brought these rules to uploads from the `/ultrareview` command.